Some history edits slip past a code review, and on Claude Opus 5.6 an edit ahead of a resent thinking block can produce a "bound to a different conversation" 400 error by default. An early pass on Claude Opus 5.5 is allowed but incomplete, since it leaves out both progress updates (`thinking` blocks with text from between tool calls) and MCP tool lists. For that reason, the check for overlooked edits needs a run on Claude Opus 5.6 itself. The procedure is the prefix check test.